Stuck on a question that the documentation he has read doesn't settle, a developer at a ferry-booking service posts it on a general programming forum. He is wiring the Claude API into the service's timetable assistant, and two days pass with no reply.

Anthropic offers two channels for questions about Claude, open to developers and users alike:

- The support team, at https://support.claude.com/
- The Discord community, at https://www.anthropic.com/discord

He can put the question to either one. Writing it clearly means naming the model he calls, Claude Opus 5.6 (`claude-opus-5-6`), and describing what he sent and what came back.

A few common questions already have pages of their own that he can check first. The Quickstart at platform.claude.com/docs/en/get-started covers a first API call, platform.claude.com/docs/en/about-claude/pricing has complete pricing, and platform.claude.com/docs/en/about-claude/model-deprecations gives the lifecycle status and retirement commitment of every model.